Whether a desktop task finishes because Claude stopped requesting tools or because the allowed rounds ran out, the caller of Anthropic's sample computer use loop gets the same thing back: the `messages` conversation history. Until then, every round sends this Python SDK request, where `TOOLS` holds only the `computer_toolset_20260801` entry:

```python
client.messages.create(model=model, max_tokens=4096, messages=messages, tools=TOOLS)
```

The number of rounds is set by a third argument whose default is 10. The function that behaves this way is `sampling_loop`:

```python
def sampling_loop(model: str, messages: list[MessageParam], max_iterations: int = 10)
```